**Computer Use Demo conventions for structured data, interfaces and errors?**

Each of the three has a rule in the coding standards of the Computer Use Demo, found in `computer-use-demo/CONTRIBUTING.md` in anthropics/claude-quickstarts. Structured data goes in dataclasses, and the guidelines point to `tools/base.py` for examples to follow. Interfaces are defined with abstract base classes, abbreviated ABC. Errors are handled with two named classes, `ToolError` and `ToolFailure`. The second of those, `ToolFailure`, also appears in the tool development guidelines as one of the result types a tool can use, alongside `ToolResult` and `CLIResult`.